Besides the Admin API, a Console Admin API key opens several other interfaces for its Claude Console organization. Through the Rate Limits API it reads the organization's rate limits and sets workspace limits. Through the Claude Code Analytics API it reports on Claude Code productivity. It can also read the IP allowlist, using endpoints that are in beta.